`claude-mythos-5-2`, `claude-mythos-5-1` and `claude-mythos-5` are the aliases, or recommended model IDs, of the current Claude Mythos models. In order, they identify Claude Mythos 5.2, Claude Mythos 5.1 and Claude Mythos 5. Each model has a context window of 1M tokens and can produce at most 128K output tokens. The three are Active for verified organizations only.